`display_name` is the field that replaces `name` on RBAC (role-based access control) roles in Claude Enterprise organizations, on API version `2026-10-21`. It appears in both role operations affected by the change, list and retrieve, which the SDKs offer under `client.beta.organization` as `.rbac_roles`. The old `name` field is simply missing from those responses, with no error to announce it. Newer Anthropic SDK and `ant` CLI releases send this version by default.